**Three Postures Compared: `guide`, `assist` and `teach`**

The `memo` skill in Anthropic's legal-clinic plugin (repository anthropics/claude-for-legal) scaffolds IRAC memos, meaning Issue, Rule, Application, Conclusion, for law clinic students. How much it supplies depends on `pedagogy_posture`, a setting read from the supervisor guide at `~/.claude/plugins/config/claude-for-legal/legal-clinic/guides/<practice-area>.md`. Absent a guide, or absent a posture in the guide, the fallback is `guide`. In the table, a "framework" is a general rule statement offered as a starting point.

| | `guide` (default) | `assist` | `teach` |
|---|---|---|---|
| What the skill produces | The IRAC structure and the research-gap list | The memo scaffold and framework rule statement, filling what can be filled | No framework and no scaffold content |
| What the student does | Drafts each rule statement from research | Edits, and learns by reviewing flagged items | Frames the issues, states the rules from research, does the application |
| How the skill responds | Gives feedback on the draft | Flags items for student review | Gives feedback and asks leading questions when the student is stuck |
| When a model appears | A framework rule for a section is offered only after one try | The framework rule is supplied with the scaffold | A model rule statement or application paragraph only after two attempts, and only for the section causing trouble |

Two details distinguish the ends of the range. Although `assist` is the most generous posture, it still leaves the `[STUDENT ANALYSIS]` and `[STUDENT CONCLUSION]` blocks blank by design, so it never writes the application or the conclusion. In `teach`, the skill also tracks what the student got right and wrong, which lets the supervisor see progress.